Step 2, Model Revenue, is a stage of Task 2 (Financial Modeling) in the initiating-coverage skill, which belongs to the equity-research plugin in Anthropic's `anthropics/financial-services` GitHub repository. Task 2 extracts a company's historical financials and builds an Excel financial model with projections and scenarios. Step 2 opens with a flag: "CRITICAL: This is the most important and detailed part of the model." It comes after Step 1, which extracts historical financials, and before Step 3, which models operating expenses.